Inner TLS, in MCP tunnels on Claude Platform (research preview), is a second TLS handshake carried inside the tunnel's plaintext WebSocket stream. Its endpoints are Anthropic's back end and your proxy, the routing component that runs in your network. During the handshake the proxy presents a server certificate signed by a certificate authority (CA) that you registered on the tunnel. Only you hold the private key, so the transport provider cannot read request or response payloads.